**Field guide: mail values on a self-hosted Managed Agents server, one setting at a time**

A self-hosted Claude Managed Agents server uses its `mail` settings to send risk detection emails about newly flagged high-risk sessions. Each entry below names a value, what it must satisfy, and the log text that appears when it doesn't.

**`mail.port`.** Port `465` is not usable. It expects TLS from the start of the connection, and the server says so: `mail.port: 465 is a port for TLS from the first byte`. Use `587`. The port, or the mail server behind it, must offer STARTTLS, the upgrade of an open connection to TLS. `the server does not offer the upgrade` means you need a different mail server or port that offers it.

**`mail.host`.** The name has to be one that appears on the mail server's certificate. If it isn't, the message is `the certificate is not valid for the configured host`, and the fix is to change `mail.host` to a listed name.

**Host and port together.** Your server has to reach them directly. For `i/o timeout`, `connection refused`, or `lookup`, recheck both values and confirm that direct access.

**The certificate's issuer.** `the certificate is signed by an authority this host does not trust` has two remedies. Use a certificate from an authority that your server already trusts, or set the server up to trust your own certificate authority.

**Email addresses.** Write them as `local@domain`. A value such as `Risk Alerts <alerts@example.com>` includes a display name and produces `must be one plain email address`, while `alerts@example.com` has the right form.

Restart the server after changing any of these.